# Three ways to place a user in a Zoom breakout room, compared

The Zoom Windows Meeting SDK has three calls for putting someone in a breakout room ("BO" in the SDK's names). The right one depends on whether the rooms have started and whether the user already has an assignment. The Zoom plugin in Anthropic's knowledge-work-plugins repository shows all three in its breakout rooms example.

| Situation | Role | Call |
|---|---|---|
| Rooms have not started | Creator (`IBOCreator`) | `AssignUserToBO(userId, roomId)` |
| Rooms are running, user is new | Admin (`IBOAdmin`) | `AssignNewUserToRunningBO(userId, roomId)` |
| Rooms are running, user is already assigned | Admin (`IBOAdmin`) | `SwitchAssignedUserToRunningBO(userId, newRoomId)` |

The start of the rooms separates the first row from the other two. After the rooms are created, the Admin opens them with `StartBO()` and closes them with `StopBO()`. The example checks `CanStartBO()` beforehand, and when that returns false it suggests confirming that the rooms were created and users were assigned.

All three calls take IDs. For preassignment, the example begins with display names and translates them through `IBOData`, the Data role that reads room information. It walks `GetUnassignedUserList()` and compares each `GetBOUserName(uid)` with the wanted name to find the user ID. For the room ID, it walks `GetBOMeetingIDList()` and compares `GetBOMeetingByID(rid)->GetBOName()` with the room name.

```cpp
// Before rooms start
bool success = creator->AssignUserToBO(userId, roomId);

// While rooms are running
success = admin->AssignNewUserToRunningBO(userId, roomId);
success = admin->SwitchAssignedUserToRunningBO(userId, newRoomId);
```

In the typical role combinations, a host holds Creator, Admin and Data, while a co-host holds Admin and Data.